Sequential, parallel and evaluator-optimizer workflow patterns aren't mutually exclusive, according to Anthropic's "Common workflow patterns for AI agents—and when to use them" (March 5, 2026), and they can be nested as complexity demands. An evaluator-optimizer workflow might use parallel evaluation, with multiple evaluators assessing different quality dimensions simultaneously. A sequential workflow might include parallel processing at certain stages, where multiple independent operations happen before the next step begins.